Label printers in a warehouse act the moment a tool fires. The developer whose streaming loop connects them to Claude Opus 5.6 handled the stop reasons she knew and let everything else fall through to printing.

A manual tool loop on the Claude API should execute tools only when `stop_reason` is `tool_use`. Two raises close the gap in Python. One covers `schema_enforcement_failed`, which signals that the output never matched the schema. The other catches any leftover reason when tool blocks are present:

```python
if response.stop_reason == "schema_enforcement_failed":
    raise RuntimeError("output never matched the schema")

tool_uses = [b for b in response.content if b.type == "tool_use"]
if response.stop_reason in ("end_turn", "refusal") or not tool_uses:
    break
if response.stop_reason == "max_tokens":
    raise RuntimeError("tool input truncated; retry with a higher max_tokens")
if response.stop_reason != "tool_use":
    raise RuntimeError(f"stopped early: {response.stop_reason}")
```

`pause_turn` is dealt with before these lines.